**Q: How long is the Study Intervention section meant to be in the clinical-trial-protocol skill? Same outline for devices and drugs?**

The target for Section 6 (Study Intervention) is about 1,000 lines, and the section varies with how complex the intervention is. Within it, subsection 6.1, Study Intervention(s) Administration, has a target of 300 lines.

The outline is not shared. Step 3 of the clinical-trial-protocol skill, part of Anthropic's anthropics/healthcare repository, defines one version of 6.1 for devices and another for drugs and biologics, each set at 300 lines. The device version includes items such as a detailed device description and training requirements, while the drug version includes formulation details and a pharmacokinetics summary where known.